**Q: "Claude Models on Google Cloud" seems to come in two flavors. Does Anthropic's US-inference pricing apply to both?**

It applies to only one of them. Anthropic's `inference_geo` pricing is 1.1x the standard rate for `"us"` on Claude 4.6 and later models and standard pricing for `"global"`. It covers three platforms:

- the first-party Claude API
- Claude Platform on AWS
- Claude Models on Google Cloud (Anthropic managed)

Claude Models on Google Cloud (Google managed) is partner-operated and has its own regional pricing. AWS has a similar split: Amazon Bedrock is partner-operated and also has its own regional pricing, unlike Claude Platform on AWS. On both partner-operated platforms, the endpoint URL or inference profile determines the inference region, so `inference_geo` isn't applicable.